An operations engineer moves an app with embedded Zoom meetings from its own domain to a folder under the company's main site. It worked before the move, and now the page cannot get the credential that it needs from the server in order to join.

The routing step of the Meeting SDK runbook, in the Zoom plugin of Anthropic's knowledge-work-plugins repository, covers this case. The signature endpoint, which is the server route that supplies the Zoom Meeting SDK signature, must be reachable from the frontend, and the runbook recommends a same-origin proxy for it.

Serving an app from a folder is a subpath deployment, and for those the runbook says to verify two things: the fetch URLs that the frontend uses and the reverse proxy rewrites. The engineer should confirm that the URL the page requests, once rewritten by the proxy, actually arrives at the signature endpoint.